Outdated docs and hallucinations are the two bad foundations for AI answers that one Claude marketplace listing names. Its proposed alternative is "verified, permission-aware information" drawn from the trusted knowledge layer of a company. The listing making this claim belongs to Guru, and the component said to connect that layer to Anthropic's Claude is Guru's MCP Server.